**Q: I'm in HR and not technical at all. A coworker mentioned the Justworks Official MCP Server for Claude, and I assumed it was meant for developers who write code. Am I wrong?**

That assumption is mistaken. The Justworks Official MCP Server, a Claude marketplace listing that connects a Justworks account to Claude, describes itself as "Built for HR professionals who need their tools to work where they already are." According to the listing, users ask questions in plain language, run reports and pull team data within Claude. The listing also says that team data can be pulled "instantly", and it names HR admins as the people who get access to records such as member rosters, payroll history and paystubs.